**Fixing TypeScript import lines after uninstalling the Claude Code SDK**

Once the old package is uninstalled and the new one is installed, TypeScript files may still contain a line like this one from the Claude Code SDK:

```typescript
import { query, tool, createSdkMcpServer } from "@anthropic-ai/claude-code";
```

Each such line needs its package string rewritten throughout the project. The names inside the braces here stay as they are, and the statement ends up pointing at the Claude Agent SDK package, `@anthropic-ai/claude-agent-sdk`:

```typescript
import { query, tool, createSdkMcpServer } from "@anthropic-ai/claude-agent-sdk";
```